**How to diagnose a `400` when adding a repository to a Claude Tag Bundle**

Adding a repository through the Claude Tag API (a beta for Claude Enterprise organizations) can fail with a Bundle error or a repository error. Both families use status `400`, so the status alone doesn't separate them.

1. **Read `error.details.error_code`.** Bundle errors are `bundle_on_call`, `bundle_attachment_not_supported`, `cmek_operation_unsupported`, and `cmek_not_ruled_out`. They can follow a change to instructions, repositories, plugins, credentials, or domain entries. Repository errors arise from requests that contain an added repository entry.

2. **Check for a CMEK code.** CMEK stands for customer-managed encryption keys. With `cmek_operation_unsupported`, your organization uses them, and the message may read "{field}: entries cannot be added through this API for an organization that uses customer-managed encryption keys". With `cmek_not_ruled_out`, your organization uses CMEK, has approval for it, or is set up so that Anthropic can't rule it out. Under either code, the API won't add repositories or plugins and won't add or update credentials or domain entries. Ask your Anthropic account team which changes are open to you.

3. **Work out which entries are added.** Read the Bundle's repositories now. Any entry in your request that is absent from the same list in that current read counts as added.

4. **Handle `repository_not_available`.** An added entry names nothing that Claude's GitHub App reaches in a GitHub organization connected in claude.ai. The response lists the problem entries in `error.details.repositories`. Compare each with the connection in claude.ai and with the App's installation.